A connection to Instagram, Facebook, TikTok, YouTube, LinkedIn, Threads or Google Business Profile does not mean that those platforms back the tool making the connection. The Claude marketplace listing for Windsor.ai for Social Media says so directly: it describes Windsor.ai as independent, with no affiliation to the connected platforms and no endorsement from them.